An accountant receives a month-end packet for a client who runs a print shop on Zoho Books. Before trusting the figures she needs to know which ones were read straight from the books and which came from a file the owner exported. The month-end-prep skill in Anthropic's Small Business plugin anticipates this. Its Zoho Books reference says the connector does not hold bills, vendor payments, bank transactions or a bank feed, journals, or any report, whether P&L, cash flow or aging. Claude is told to state this in the close packet. The reason given is the accountant's own: she needs to know which parts came from the connector and which from an export. In the print shop's packet, the P&L, for example, cannot have come from the connector.